**Q: What exactly was `v1` in the single-agent-loop-kit support-desk example, and was it finished?**

Variant `v1` was the first worklist item in the support-desk example plan, dated 2026-10-08, in Anthropic's single-agent-loop-kit repository. It folded the `returns` subagent into the main agent as a skill plus tools, and the router, which already saw every request and wrote the final reply, became that main agent. The variant was compared with `baseline`, the system as it started.

Two things were still outstanding in the plan, and the item's checkbox remained unticked. The with/without-skill check had not yet been run, and the returns subagent code had not yet been deleted. The measured result line for `v1` was removed from the plan after the run.